A `tools` list containing `{"type": "agent_toolset_20260401"}` equips a Claude Managed Agents (beta) agent with the built-in toolset. These tools execute automatically in the session sandbox, and that sandbox handles bash, file operations and code execution. A developer coming from a Messages API loop can stop provisioning a sandbox for code that the agent generates. In Python, the declaration is part of the agent definition:

```python
agent = client.beta.agents.create(
    name="Task Runner",
    model="claude-opus-5-6",
    tools=[{"type": "agent_toolset_20260401"}],
)
```